A service account managed with the public beta Anthropic Terraform provider holds one of two org-level roles, "admin" or "developer", with `developer` as the default. Deleting the role line from a configuration later leaves whatever role is currently set in place. The role is chosen through the optional String argument `organization_role` on the `anthropic_service_account` resource:

```terraform
resource "anthropic_service_account" "example_service_account" {
  name              = "ci-deploy-bot"
  organization_role = "developer"
}
```